**Finding and reading Drive files with Claude**

Suppose the answer to your question sits in a file stored in Google Drive, and you want Claude to locate that file and read what it says. Those two abilities, searching Drive files and reading them, come from a connector, which is the Claude apps' term for an integration with another service. The right choice here is the Google Drive connector, a different connector from the Gmail one that works with email.